# Questions and answers: long-running and unattended work in Claude Code 2.1.330

These answers cover Claude Code, Anthropic's agentic coding tool, as changed in version 2.1.330.

**How long can a recurring task keep going?**
Recurring scheduled tasks and `/loop` can run for up to 30 days, provided their session keeps running. The earlier limit was 7 days. They also say when they end.

**Does the longer limit apply to a task created on an older version?**
No. A task made before this release still ends at 7 days.

**What happens to a risky `rm` when no one is present?**
It is refused. The release made more `rm` commands ask for approval when their target is the root, home, a top-level folder or the working folder, and refusal is the outcome where nobody can answer.

**Can a self-hosted runner begin inside one folder of a repository?**
Yes. The flag `--start-dir`, or its environment variable `SELF_HOSTED_RUNNER_START_DIR`, has Claude start its work in such a folder. Using it does not alter how settings and hooks load.

**How can an operator see how long runners take to get going?**
The runner's `/metrics` gained two measurements. For orchestrator-spawned runners, `claude_code_self_hosted_runner_order_to_registered_seconds` gives the seconds between a work order being issued and registration being accepted. For runners started for a session, `claude_code_self_hosted_runner_order_to_first_session_seconds` gives the seconds between the work order and the handover of the first session.